Legacy ZDR, short for legacy zero data retention, is an arrangement under which Claude Fable 5.2 isn't available unless Anthropic expressly authorizes it. The model requires 30-day data retention. An organization with this arrangement that migrates from Claude Opus 5.5 therefore has a step that precedes all others: either enable 30-day retention for the workspace, or confirm eligibility with its Anthropic account team. The model ID change comes afterward, shown here in Python:

```python
model = "claude-opus-5-5"  # Before
model = "claude-fable-5-2"  # After
```